To clear the error `the work item carried no sessions token` in a Claude Managed Agents self-hosted sandbox, consider how your worker is arranged. When a spawn script starts a sandbox for claimed work, the session's secret has to travel with it, so have the script pass `ANTHROPIC_WORK_SECRET` into that sandbox. When polling and running happen together in one process and the message keeps appearing in the log, the next step is to get in touch with support.